The quickest path, a developer suggests, is to tell the account team that the company's Claude organization holds no health data. His project is a facilities-maintenance ticket router, and it needs Claude's most capable models with zero retention. The company, a home-care provider, has a Business Associate Agreement (BAA) with Anthropic along with Legacy Zero Data Retention (ZDR).

With that pair of arrangements, he must not make the statement. The company should not confirm that its current organization is free of protected health information (PHI), whether in the Verification Portal or through its account team.

The correct route is to use Enterprise Frontier Safeguards (EFS), the beta ZDR offering, in a new organization and run the ticket router there. EFS is not HIPAA-eligible and the BAA doesn't cover it, so no PHI may be sent to the EFS workspace.